The head brewer answers approval requests between batches, sometimes twenty minutes late. The developer of the brewery's hop-ordering agent, written in TypeScript on `claude-opus-5`, wants to know what value to hand back and what a late "yes" covers.

In the Claude SDK browser toolset, which is in beta, the `confirm` callable answers with a boolean. `true` (Python: `True`) runs the pending call, and `false` (Python: `False`) refuses it.

```typescript
import type { BetaConfirmContext } from "@anthropic-ai/sdk/helpers/beta/toolsets";

const confirm = async (ctx: BetaConfirmContext): Promise<boolean> =>
  ctx.member === "left_click" ? askBrewer(ctx) : true;
```

`askBrewer` is the developer's own function; it should show the member, page URL, and input, escaping characters outside printable ASCII in the URL and input. The brewer's approval covers the page as the last state report showed it. The supplier's page can change before the call runs, so the click may land on something other than what the brewer agreed to.